**Opacity of MCP state handles**

Opacity is one of the properties that a Model Context Protocol (MCP) server should consider when designing a state handle, the string that a creation tool returns and later tool calls pass back as an argument. An opaque handle reveals nothing of the server's internal structure. Handles that encode such structure invite parsing or guessing, whereas opaque identifiers do not. The point comes from non-normative tool design guidance in specification version 2026-07-28.